The status bar says running, but no new lines have appeared for several minutes. A developer of a genealogy research agent had paged back to reread what it found in an early census record, and now the screen looks frozen.

Nothing is wrong with the Claude Managed Agents session. In the terminal view of `ant beta:sessions connect`, which requires `ant` CLI version 1.32.0 or later, Page Up and Page Down scroll through the transcript, and scrolling up pauses live following. Following is the behavior that keeps the view on the conversation as the agent works, so while it is paused he keeps seeing the older part he scrolled to.

Pressing End resumes following. The routine for rereading during a live run is Page Up to go back, Page Up or Page Down to move around, and End to follow live again.